Bedrock's InvokeModel API on `bedrock-runtime` accepts direct cURL calls to Claude at a path of the form `/model/global.anthropic.claude-opus-5-6/invoke`. The JSON body holds `anthropic_version`, `max_tokens`, and `messages`. Authentication combines SigV4 signing, an access key pair, and a session token header, with the three credentials read from environment variables.

```bash
curl https://bedrock-runtime.us-west-2.amazonaws.com/model/global.anthropic.claude-opus-5-6/invoke \
  --aws-sigv4 "aws:amz:us-west-2:bedrock" \
  -u "$AWS_ACCESS_KEY_ID:$AWS_SECRET_ACCESS_KEY" \
  -H "x-amz-security-token: $AWS_SESSION_TOKEN" \
  -H "content-type: application/json" \
  -d '{
    "anthropic_version": "bedrock-2023-05-31",
    "max_tokens": 1024,
    "messages": [{"role": "user", "content": "Hello, world"}]
  }'
```